Learning JavaScript in evening classes, Owen wonders how moving a slider could change a box on the page right away. He is looking at the design-playground template of the playground skill, in the Playground plugin (GitHub repository anthropics/claude-plugins-official), which guides the building of single-file HTML explorers for visual design.

The template renders the preview by applying state values directly to a preview element's inline styles. State is the object holding the current values, such as `radius` and `padding`. Its `renderPreview()` function, shown here without the shadow line, gets the element by its id and writes to its styles:

```javascript
function renderPreview() {
  const el = document.getElementById('preview');
  el.style.borderRadius = state.radius + 'px';
  el.style.padding = state.padding + 'px';
}
```

Each value has `'px'` appended. If `state.radius` is 12, the element's `borderRadius` becomes `12px` when the function runs.